**Questions and Answers on Claudeforce**

**What is Claudeforce?**
It is the step by which Salesforce and Anthropic deepened their partnership in August 2026. Anthropic's Salesforce case study describes it as bringing four things from Salesforce directly into Claude: data, workflows, business logic, and governance.

**What shipped at launch?**
Claudeforce launched with Salesforce in Claude, a plugin that includes 37 prebuilt sales skills.

**Who uses the plugin, and for what?**
Sellers and agents use it. From within Claude they can reason over the full revenue cycle, automate pipeline updates, and take governed action.

**What is Headless Toolkit?**
Headless Toolkit exposes the full capabilities of the Salesforce platform, so that both humans and agents can build, act, and deliver experiences on any surface.

**How does Claudeforce relate to Headless Toolkit?**
According to the case study, Claudeforce positions Claude as the preferred model for third-party AI experiences built on Headless Toolkit.

**What has Salesforce's leadership said about pairing Claude with enterprise data?**
Marc Benioff, Salesforce's Chair and CEO, spoke of fusing Claude's "extraordinary reasoning" with the trusted data, workflows, and governance every enterprise runs on. By doing so, he said, "we're delivering a dynamic interface that thinks, reasons, and acts." He added a prediction of his own: "This is how every business will run."